The Binder Gauntlet back-tests page, in Anthropic's life-sciences repository, tells users to expect a panel of designed helical miniproteins to score above every real binder in its PD-L1 table, and not to read that as tighter binding. The screen's programs, ESMFold2 and Protenix, are most confident about idealised de novo proteins folded from one sequence and least sure of natural domains and antibody loops. Folding the binder without an alignment favours de novo proteins, and a panel selected with these same programs scores well on them by construction.